Claude Code, like the Claude Agent SDK, resolves the active Anthropic profile from `$ANTHROPIC_PROFILE` first, then `<config_dir>/active_config` in the configuration directory, and finally the literal name `default`. A profile is a named configuration file that the Claude SDK and the `ant` CLI both read, and it allows a change of environment with no code edits. Since the order is shared, a Workload Identity Federation profile authenticates those two tools without additional setup.